Before approving a new integration, an IT administrator at a manufacturing company likes to read the names of the tools it exposes. The sales team has asked for Apollo in Claude, and he starts with the tools that look things up: people, companies, saved contacts, email series, and open jobs.

The Claude marketplace listing for the Apollo.io connector includes these search and lookup tools:

```
apollo_search_people
apollo_search_organizations
apollo_search_contacts
apollo_search_sequences
apollo_get_job_postings
```

Four of them begin with `apollo_search_`, and one begins with `apollo_get_`. The listing's description gives him context. The connector searches Apollo's database for people by title, seniority, location, and time in role, and for companies by criteria such as industry, size, and funding. Contacts are people saved in Apollo, sequences are multi-step email series, and job postings are one origin of the hiring signals it surfaces.